A crossword site wants the shortest possible signup: a solver clicks a button, approves with a Claude account and lands on today's puzzle. The legal pages are drafted but appear nowhere in that path.

Sign in with Claude, which is in beta, needs one more screen. Section 2 of the Linked Identity Terms requires the developer to maintain a privacy policy that covers Sign-In Data, such as name and email address. The site must present that policy, together with its own terms, before it creates an account for the solver.

The place for this is Step 5 of the flow, where the back end creates or links the account. When the ID token's `sub` claim, the user's identifier for this app, is new and no account has the same email address, the site shows both documents first and creates the account afterward.